**Searching the package registry for the wrong word**

The IT group at a regional bus operator tells an intern that Claude is available through the company's Microsoft AI platform. She is building a TypeScript script that turns service disruptions into short passenger notices, and her npm searches for an Anthropic package with "Microsoft" in its name are not getting her anywhere.

The platform is Microsoft Foundry, and the package is named after it:

```bash
npm install @anthropic-ai/foundry-sdk
```

It provides the `AnthropicFoundry` client, which is the TypeScript client for Claude on Microsoft Foundry. Foundry is one of several platforms that the Anthropic TypeScript SDK supports through dedicated packages. Others include `@anthropic-ai/bedrock-sdk` for Amazon Bedrock and `@anthropic-ai/vertex-sdk` for Claude Models on Google Cloud (Google managed), and neither of those supplies the Foundry client.